A furniture retailer's cloud engineer likes to create and control encryption keys herself. She has three candidates for the workspace behind a product-description generator on Claude Platform on AWS: a Google Cloud KMS key, a multi-region AWS KMS key and an AWS KMS key held in a separate account.

The feature is customer-managed encryption keys (CMEK), and none of the three qualifies. On Claude Platform on AWS, CMEK works only with AWS KMS keys, so Google Cloud KMS and Azure Key Vault keys cannot be registered. An eligible key meets these conditions:

1. It is a single-region KMS key.
2. It is in the same AWS account and region as the workspace it is attached to.
3. Its key policy grants access to this service principal:

```text
aws-external-anthropic.amazonaws.com
```

She creates a new single-region key in the workspace's account and region, with that grant in its policy.